Some keys have no organization of their own, and every request they make to retrieve a plugin marketplace has to state which organization to read. They do so by giving that organization's UUID or `org_`-prefixed ID as a query parameter. The parameter is `organization_id`, otherwise optional, on the Get Plugin Marketplace endpoint of the beta Plugins API in the Claude API. Only Claude Enterprise organizations without HIPAA readiness enabled can use that API.